**Conditions for running the attack surface analysis**

The attack surface analysis in the Claude Security plugin for Claude Code comes with three instructions for the user. It should be run in auto mode, Claude Code should stay open until the analysis has finished, and the checkout of the repository should be left as it is during the run. If the checkout changes, the analysis normally stops after the stage that is running, and its report then reads `unverified`.